# Briefing for Administrators: Claude Code on the Web, Version 2.1.334

**Audience:** Owners and admins who manage Claude Code on the web, including self-hosted environments.

**GitHub linking can be restricted.** Anthropic added a setting named Git providers. With it, Owners on Team and Enterprise plans can limit which GitHub organizations and which personal accounts can be linked to their organization. The setting is off by default, so it limits nothing until an Owner turns it on.

**Environments are easier to tell apart.** In admin settings, the Default environment list now sorts its entries under two headings, Anthropic-hosted and Self-hosted.

**Outdated runners are flagged.** When some runners in a self-hosted environment are too old for a model, the environment's admin details show a warning. It gives the name of the model and the minimum Claude Code version.

**Identifiers are available inside sessions.** Running `/status` in a session on a self-hosted environment now lists the environment's name and ID and the machine's name and ID. Each ID has its own copy button.

**Two actions now ask first.** Regenerating or deleting a scheduled task's API token brings up a confirmation. So does Rewind in a cloud session, where no Undo exists; that confirmation offers a "Don't show again" option.

**Multi-repository sessions are clearer for members.** In a cloud session that has several repositories, the Changes pane names the repository being shown and can switch to another. Comments left on a diff now usually tell Claude which repository they are about; Anthropic's changelog says "usually", not always.